**Pending programmatic calls and the single reply message**

Pending programmatic calls are the `tool_use` blocks that Claude's paused code is waiting on in programmatic tool calling on the Claude API, which needs the code execution tool at `code_execution_20260120` or later. The client answers all of them together: one user message with a `tool_result` for each call. It does so again every time the code pauses. With two pending calls:

```json
{
  "role": "user",
  "content": [
    { "type": "tool_result", "tool_use_id": "toolu_abc123", "content": "[{\"customer_id\": \"C1\", \"revenue\": 45000}]" },
    { "type": "tool_result", "tool_use_id": "toolu_def456", "content": "[{\"customer_id\": \"C2\", \"revenue\": 38000}]" }
  ]
}
```